Dependency issues in the Zoom Video SDK for Windows headers mean that a C++ file cannot include them in just any sequence. The file opens with `<windows.h>`, follows it with `<cstdint>` to supply `uint32_t`, and then lists standard library headers such as `<iostream>` and `<string>`. Only afterwards come `zoom_video_sdk_api.h`, `zoom_video_sdk_interface.h`, `zoom_video_sdk_delegate_interface.h` and `zoom_sdk_raw_data_def.h`, in that sequence. The Zoom plugin's Build Errors Guide, in Anthropic's knowledge-work-plugins repository, sets out this rule under the heading "Include Order (CRITICAL)".